The "treat that answer as done" lines, suggested for Claude Opus 5.5 chat system prompts, tell a model to consider a prior answer finished and think about the new message. On Claude Fable 5.2, the guidance depends on the use case. Omit them wherever the model should keep re-examining what it said earlier. In other settings, run a test first to see whether Claude Fable 5.2 still points out its own mistakes, and decide on adopting the lines afterward.